Breaking changes are something to plan for when managing Anthropic resources with Terraform, because the official provider is still a beta. A configuration names one minor version in its root module, chosen as the newest that the Terraform Registry lists. The constraint goes in the `required_providers` entry for `anthropics/anthropic` and looks like this:

```hcl
anthropic = {
  source  = "anthropics/anthropic"
  version = "~> 0.3.0"
}
```